Some idle Claude Code sessions used to stay alive without limit, holding both their own process and the background service open although nothing was running in them. Release v2.1.214 ended that exception and stopped their processes like those of any other idle session. The sessions affected were the ones sent to the background from a conversation, by pressing `←` or by running `/background`.